Still available, no longer the current Opus model, and not retiring before February 5, 2027: those three points describe where Claude Opus 4.6 stands after its February 5, 2026 release. A product built on it can keep calling it, though its owners should consider a move to the current model in the line, Claude Opus 5.6. The status label for this stage is Active (legacy).